**Q: Nobody pressed Esc, because this is an Agent SDK app. So why does my mod see `the session was stopped and nobody has sent input since`?**

In an Agent SDK session or a `claude -p` run, that refusal reason means the run was interrupted, for example when the application called the Agent SDK's `interrupt()`. This refusal can be retried. Have your Claude Code mod keep the refused call's arguments and make the call again from a `turn.complete` hook after the next message from the user or the SDK application. Nothing queues or repeats the call for you. If `turn.complete` fires before that message, for the interrupted turn or a subagent's turn, the retry is refused again, so hold the arguments for a later one.